**I can't post in `#enterprise-managed-auth-ig`. We have EMA interop results to share, so where did that group go?**

That channel on the MCP Contributors Discord is archived and read-only, which is why you can't post. The Enterprise-Managed Authorization (EMA) Interest Group was folded into the Model Context Protocol (MCP) Authorization Interest Group and no longer runs as a standing separate group.

The topic itself was active at consolidation and carries on. Share your interoperability results across the identity provider (IdP), client and authorization server in the EMA interop thread in `#auth-ig`. To present interoperability or deployment progress live, request a deployment-report slot on the Auth IG Call by replying to that call's agenda thread.